**Avoiding two credential headers behind a gateway**

Behind a gateway that reads the API key from `X-Api-Key`, the goal is for the `ant` CLI to send that header and drop its usual `Authorization` header. Dropping it requires that both `ANTHROPIC_API_KEY` and `ANTHROPIC_AUTH_TOKEN` be unset. The key itself goes into `ANTHROPIC_CUSTOM_HEADERS`, which needs the latest `ant` and isn't honored on Claude Models on Google Cloud (Anthropic managed).

```bash
unset ANTHROPIC_API_KEY
unset ANTHROPIC_AUTH_TOKEN
ANTHROPIC_CUSTOM_HEADERS="X-Api-Key: <key>" ant models list
```

Named profiles change the outcome. If `--profile` is present and no key or token is piped in, the Claude API request leaves that line out of consideration.